**Q: My understanding is that in anthropics/commerce-agents, choosing between the Messages API version and the Agent SDK version doesn't limit which cloud I can use. Correct?**

Correct. The support matrix in the Claude Commerce Agents deployment guide marks both the Messages API runtimes and the Claude Agent SDK runtimes as supported on all five platforms it lists: the Anthropic API, GCP Vertex AI, AWS Bedrock, Microsoft Foundry, and an in-house gateway. That holds for the shopping agent and the merchant agent alike. The two paths differ in where you select the platform: the Messages API runtimes use `client=` on the agent, and the Agent SDK runtimes use `options.env`. The repository's third path, Managed Agents, is the one with narrower platform support.